Java developers calling the Claude API get builders and `CompletableFuture`-based async from Anthropic's Java SDK, which is published as `com.anthropic:anthropic-java` and currently stands at `3.27.0`. For .NET Standard 2.0+ projects, including those that want `IChatClient` integration, the official client is Anthropic's C# SDK. On NuGet it is called `Anthropic`, and the newest release is `13.25.0`.